Tomás, a freelance front-end engineer, has written the HTML for a recipe picker that will appear inline in a Claude conversation. His script file is empty, and he wants the first statement that creates the object his page will use to talk to the host.

For an MCP app widget, that object is an instance of the `App` class from `@modelcontextprotocol/ext-apps`. The messaging reference in the `build-mcp-app` skill of Anthropic's `mcp-server-dev` plugin constructs it with three arguments:

```js
const app = new App(
  { name: "MyWidget", version: "1.0.0" },
  {},                       // capabilities
  { autoResize: true },     // options
);
```

The first argument carries the name and version, and "MyWidget" is a placeholder that Tomás replaces with his own name. The second holds capabilities, empty in this example. The third holds options, here `autoResize: true`, which lets the host iframe height track the rendered content.